The IT manager of a logistics company is estimating staff time for running Claude through the company's own cloud account, and he assumes the duties will match today's.

They grow. After a move from Claude Enterprise to Claude Desktop on 3P, where the desktop app sends model inference through a third-party provider, admins are responsible for the cloud account, device configuration, cost controls, and monitoring.

He manages settings in one of three places: the web-based Enterprise Admin Console, an MDM (device management) profile, or a bootstrap server that the company hosts. That choice also decides where access is handled. In the console, he adds users and groups, connects SSO and SCIM, and sets permission policies for each group. With MDM or a bootstrap server, he manages access through those tools and the cloud provider's identity tools.